`allowed_hosts`, written `allowedHosts` in Java and PHP and `AllowedHosts` in C# and Go, can let code in a Claude Managed Agents (beta) cloud sandbox with `limited` networking reach `api.anthropic.com`. When it does, and that code calls the Claude API, the Claude API restrictions on limited sandboxes apply. Under those restrictions, the API rejects some calls that come from the sandbox.